An organization's usage balance can be charged for one-to-one Slack DMs with Claude from members who never connected a Claude account, just as it is for their requests in channels. Each member gets this DM access once, for a limited period whose clock starts at the first DM that Claude answers at the organization's expense. Both kinds of use fall under the same Claude Tag toggle, **Restrict to your organization** on the Team plan or **Restrict to roles with Claude Tag access** on the Enterprise plan.